**Is there a recording somewhere of Anthropic's own salespeople showing how they use Claude Cowork?**

Yes. Anthropic offers an on-demand webinar titled "How Anthropic's sales team run their week with Cowork." It features two members of Anthropic's sales team: Travis Bryant, Head of US Mid-Market GTM, and Brittney Tong, Growth Account Executive. In it they show some of the Claude Cowork workflows that they use every week. The three named workflows are a daily briefing before the first meeting, a Friday forecast, and an overnight account-scoring routine.